Returning to a game project after a month, Sofia can't remember whether she restricted Claude Code's shell commands there, or how often she chose to be prompted. She has started opening settings files to find out.

The `/sandbox` panel in Claude Code shows the state of Bash sandboxing, which limits where shell commands write and connect. She types `/sandbox` and presses Enter. The panel has three tabs: **Mode**, **Overrides**, and **Config**. The **Mode** tab lists **Sandbox commands, with auto-allow**, **Sandbox commands, with regular permissions**, and **No sandbox**, and a check mark shows the one in use.

To switch, Sofia presses the down arrow to move into the list, reaches a mode with the arrow keys, and presses Enter. Claude Code confirms with a line such as `✓ Sandbox enabled with regular bash permissions`.